**Q: I thought the `agent` field on a Bedrock session response was just the agent ID I sent in. Why is it a big object?**

For Claude Managed Agents on Amazon Bedrock (beta), the response to `POST /anthropic/v1/sessions` returns the session's own copy of its agent, as a `BetaManagedAgentsBedrockSessionAgent` object with `type: "agent"`. The ID is in there as `agent.id`, alongside `name`, `description`, `model`, `system`, `mcp_servers`, `skills`, `tools`, `multiagent` and `version`.

The `version` number is the agent version that the session was created from. It is useful when you passed only the agent ID string, because that form pins the latest version for the session, and `agent.version` shows which one that was. `description` and `system` are null if unset.